Linking a Claude Managed Agents session to an environment and giving it a title both happen at session creation. In the Anthropic Go SDK, an environment made earlier with `client.Beta.Environments.New` contributes its ID as `EnvironmentID: environment.ID`, with no wrapper, whereas the title is written through `anthropic.String`. These fields sit next to `Agent` in `anthropic.BetaSessionNewParams`, the argument to `client.Beta.Sessions.New`.

```go
params := anthropic.BetaSessionNewParams{
    Agent:         anthropic.BetaSessionNewParamsAgentUnion{OfString: anthropic.String(agent.ID)},
    EnvironmentID: environment.ID, // env_...
    Title:         anthropic.String("Quickstart session"),
}
session, err := client.Beta.Sessions.New(ctx, params)
```